**Singling out rate limits among Claude API errors in Rust**

Not every API error from a message request is a rate limit, so matching the API variant alone would catch too much. A Rust worker that wants to log throttling separately narrows the arm with an `if` guard when it matches on `client.messages().create(params).await`:

```rust
Err(CallError::Api(error)) if error.kind() == ApiErrorKind::RateLimit => {
    eprintln!("Throttled: {error}");
}
```

The arm relies on `use anthropic::{ApiErrorKind, CallError};`, a crate-root import in the Claude API Rust SDK. The value that the guard tests for is `ApiErrorKind::RateLimit`.